**Q: I've been clicking all over Zoom Marketplace looking for the value to put in `ZOOM_ROLE` for my iOS Meeting SDK app, and I can't find it anywhere. What am I missing?**

You set that value yourself. In the iOS Meeting SDK reference of the partner-built Zoom plugin, kept in Anthropic's anthropics/knowledge-work-plugins repository, the origin given for `ZOOM_ROLE` is "App business logic", meaning your application decides it. Zoom Marketplace is where the reference sends you for `ZOOM_SDK_KEY` and `ZOOM_SDK_SECRET`.

`ZOOM_ROLE` is required and sets the signature role. The reference gives two values:

- `0` for attendee
- `1` for host

For starting a meeting as host, the reference also calls for `ZOOM_ZAK`, the host authorization token.